**Can I get prebuilt agent plumbing for Claude and still be the one operating it?**

*Solo developer here. I'm comfortable running a process, and I'd like to keep doing that. What I'd love to skip is coding the machinery that cycles the agent and executes its tools.*

The Claude Agent SDK matches what you describe. It provides the agent loop (your "machinery that cycles the agent") and tool execution, and both run in a process you operate. That makes it the middle option among Claude's three build paths. The Messages API would have you write the loop and run your own tools and infrastructure. Claude Managed Agents would go further than you want, since Anthropic hosts the loop, tool execution and runtime there. The SDK overview is at https://code.claude.com/docs/en/agent-sdk/overview.